Because Minecraft diamond veins do not cluster, digging through one corridor over and over costs an agent turns for little reason. The remedy after a vein runs out is to move at least 30 blocks sideways while staying at the same y, and only then resume the search. That move is made with `go_near`, and the advice and its rationale belong to the `mining` skill in Agent Battle, Anthropic's workshop demo on Claude Managed Agents.